**Q: I'm new to this. I stored my Compliance API key in our config, and now I get "API key is invalid." Can I look the key up again somewhere?**

You can't view it again, because the full secret is displayed only once. The Compliance API returns this message with a 401 status and the type `authentication_error`:

```text
API key is invalid.
```

It means the value your client sent matches no usable key. One way this happens is that the key was cut short or changed when it was stored.

Start by comparing what the client actually sends with the secret you saved when you created the key. If they differ, correct the value the client sends. If the saved copy is itself wrong, create a new key.